Dana leads platform engineering at a logistics company on Claude Enterprise. Her team keeps a folder of code-review skills in a repository, and she wants her release script to publish that folder as a package owned by the company, not by any one engineer.

The Create Plugin endpoint of the Claude Plugins API fits this job. One call to `POST /v1/organizations/plugins` creates an organization-owned Plugin together with its first version. The request body is `multipart/form-data` and carries the version's files, each in a part named `files[]`. Two fields are optional: `marketplace_id` picks the plugin marketplace the Plugin lives in, and `release_notes` describes the version. Dana's script authenticates with an Admin API key that has the `write:plugins` scope. The Plugins API serves Claude Enterprise organizations only; Claude Platform (Claude Console) organizations and organizations with HIPAA readiness enabled cannot use it.